Ease of implementation for Anthropic, weighed against a low chance of approval if the work proved hard for others, was the tradeoff attached to adding explicit cache points and TTL (time-to-live) semantics, modeled on the Claude API, to sampling in the Model Context Protocol (MCP). Sampling lets a server ask the client for model output. A different option raised alongside it was implicit caching guidance written as SHOULD statements. SEP-1577, created 2025-09-30, put both forward under cache awareness as possible follow-ups and adopted neither.